**We're about to ship a Flutter app on the Zoom Video SDK. Bundling the SDK credentials in the app and creating the token on the device should be fine, shouldn't it?**

That goes against the guidance in the `zoom-video-sdk-flutter` skill, from the partner-built Zoom plugin for Claude in anthropics/knowledge-work-plugins. Its note reads: "Keep SDK credentials server-side; generate JWT token on backend." The credentials therefore stay on your server, and your backend produces the JWT token. Joining a session is described by the skill as a "tokenized session join flow", documented in its Session Join Pattern example at `examples/session-join-pattern.md`.